Mei is onboarding a new build system at a logistics startup. Before she sets up anything new, she wants to see which identity rules her Anthropic organization already has, and then add one if nothing fits.

Both steps use one path in the Claude API, and the HTTP method decides the action. GET returns the organization's federation rules, and POST creates a new one:

```
GET  /v1/organizations/federation_rules
POST /v1/organizations/federation_rules
```

Mei lists first, reviews what comes back, and posts only if she needs a new rule. For each call she must send an OAuth access token with the `org:admin` scope, obtained from `ant auth login --scope org:admin` or from a workload identity federation rule. An Admin API key is not accepted for listing or for creating.